**Anti-pattern: using the model router as an EFS switch**

*The pattern.* An application on Claude Platform sends hard tasks to Claude Fable 5.2 and routine tasks to a model that doesn't require data retention. All calls share one workspace. The team adopts Enterprise Frontier Safeguards (EFS), the beta Zero Data Retention offering for eligible organizations that use Claude's most capable models, and expects the router to decide which calls fall under it.

*Why it fails.* EFS on Claude Platform is scoped to the workspace. After it takes effect there, each request is on EFS whatever model it names. Picking a model with no data retention requirement gives no exemption, so the routine tasks are covered exactly as the Claude Fable 5.2 tasks are.

*What to do instead.* Split the traffic by workspace:

1. Keep EFS traffic and other traffic in separate workspaces. Adding a workspace is safe for what already runs, because existing workspaces and their Developer API keys remain unchanged.
2. Have the router choose a credential as well as a model. The Developer API key or workspace ID on a request is what assigns it to a workspace.
3. Send calls meant for EFS with the key or ID of the EFS workspace, and send the others with the key or ID of a workspace that isn't on EFS.

*Limits.* Coverage means Messages API requests. Data that platform features store for their own use, such as Files API uploads, Batch API results, code execution containers and Claude Managed Agents sessions, stays outside EFS even within a Messages API request. EFS is not a HIPAA-eligible service, so protected health information must never go to an EFS workspace.